**Reference: The 24 Tools of the D&B Hoovers Connector for Claude**

The Claude marketplace listing for D&B Hoovers, a connector that supplies D&B commercial intelligence to Claude, names 24 tools. It gives their names in a single list. The groups below are a study aid based on those names.

| Group | Count | Tools |
|---|---|---|
| Companies and contacts | 9 | CompanySearchTool, CompanySummaryTool, CompanyWikiTool, CompanyCompetitorTool, CorporateFamilyTool, ContactSearchTool, ContactTool, DnBMatchTool, IDSearchTool |
| Signals and context | 7 | BomboraIntentTool, VisitorIntelligenceTool, NewsAndTriggersTool, TechnologiesInUseTool, IndustryOverviewTool, ProximityTool, UCCFilingTool |
| Lists, email and reporting | 4 | ListReadTool, ListWriteTool, EmailGenerationTool, ReportingTool |
| Links | 4 | corporate_overview_link_tool, finance_geo_segment_report_link_tool, financial_health_report_link_tool, standardized_financial_reports_link_tool |

Two naming styles appear among the tools. Twenty of them are written as capitalized words run together and end in `Tool`, as in CompanySearchTool or UCCFilingTool. The remaining four use lowercase words separated by underscores and end in `_link_tool`.

The largest group is the nine company and contact tools. Four of them begin with the word Company, and two begin with Contact. CorporateFamilyTool, DnBMatchTool and IDSearchTool complete the group. In the smaller group of four, ListReadTool and ListWriteTool form a pair by name, while EmailGenerationTool and ReportingTool stand alone. Adding the groups together, nine plus seven plus four plus four gives the full total of 24 tools for the D&B Hoovers connector.